Someone on a Team or Enterprise plan who wants Claude to operate desktop apps directly on screen cannot do so at this time. Subscribers to Pro, Max, or Ultra can, through Claude Cowork or Claude Code in the Claude Desktop app on macOS or Windows. The feature that carries this plan restriction, and that is still in beta, is computer use.